A musician managing his own bookings is deciding whether to pay for Claude, mainly so he can talk through tour plans aloud and have Claude handle his email and calendar. The plan differences for voice mode, as Anthropic described them on July 23, 2026, bear directly on his choice. The Free plan includes Claude Haiku, one connected tool and all available languages. Paid plans give access to expanded models and all of the user's connected tools, meaning services such as Gmail or Google Calendar linked in Settings > Connectors. Language is thus no reason to upgrade, but using two tools would require a paid plan. He should also budget his time, because voice conversations count toward regular usage limits.